**New Compose stack refuses to start; my umask is 077**

*Question:* I rehearsed the 0.20.0 upgrade of self-hosted Claude Managed Agents on a Docker Compose test box, and the new stack never came up. My account's umask is `077`. Related?

*Answer:* Very likely. The new stack doesn't start when it's prepared under a umask stricter than `022`, and `077` is stricter. Before you extract the archive, run:

```bash
umask 022
```

If your umask isn't stricter than `022`, this step isn't needed. While you're redoing the preparation, check where the archive sits. Choose a permanent directory, since the new stack runs from that location.